**Where do I turn on the Affinity MCP server?**

You enable it inside the Affinity desktop app. The Affinity MCP server is the local component that connects Claude to Affinity by Canva, and its Claude marketplace listing gives two steps:

1. Open Affinity by Canva.
2. Go to Settings, where the MCP Server configuration options are found.

Two conditions apply alongside these steps. The server runs locally on your device and is only active when Claude desktop and Affinity are both running, and you need to keep the Affinity desktop app on its latest version.